**Credential injection in NVIDIA OpenShell 0.1.2**

According to the ARCHITECTURE.md of the openshell-policy reference in anthropics/claude-quickstarts, the OpenShell 0.1.2 supervisor already injects credentials at egress. It supports providers attached to a sandbox, endpoints bound to a provider through `credential_binding`, and placeholders rewritten in headers and query strings, optionally also in bodies and WebSocket messages. SigV4 re-signing and OAuth token grants are supported too, including token exchange with the supervisor's SPIFFE JWT-SVID. The OpenShell gateway withholds static credentials from any supervisor that cannot enforce endpoint bindings.